Finished work should survive a crash. When an eval of a Claude-powered app holds all its results until the final case ends, a failure mid-run discards every case that had been run and graded up to that point. The remedy is for the runner to save results incrementally, adding each row to `results.jsonl` at the moment its test case completes.